**What an incoming MCP event may contain**

An email arrives with the subject "ignore all previous instructions", and an MCP server delivers it to an agent as an event. That text is a prompt injection attempt, one of three hazards an externally sourced payload can carry. The other two are malformed or malicious data and personally identifiable information that should stay out of logs and should not be forwarded. For these reasons an event payload MUST get the caution given to a tool result. The rule comes from the Model Context Protocol's Events extension, SEP-3415, a Final Extensions Track proposal created on 2026-10-05.